# A reply to a teammate whose Helm upgrade didn't stop the expiry warning

Hi Tomás,

You wrote that our self-hosted Claude Managed Agents server on Kubernetes still logs `environment key is within 30 days of expiry`, even though you upgraded the server chart and restarted the dispatcher yesterday. The server writes that line for each request made with an environment key that has entered its final 30 days, so some process is still sending such a key.

My guess is our own workers. We created their key ourselves, and the Helm charts renew only the key that they created, which happens when the server chart's `helm upgrade` runs in that key's last 60 days. A hand-made key needs `cma-server-admin`, the admin CLI at the top of the release archive.

Please keep to this order:

1. Mint a key for the same environment. Put the server API key in `ANTHROPIC_API_KEY`, leave the port-forward to the server running, and pipe the key in:

   ```bash
   echo "$ANTHROPIC_API_KEY" | ./cma-server-admin mint-key \
     -base-url http://127.0.0.1:8400 -env env_01595EKxaaTTGwwY3kyXdtbs -key-file -
   ```

   You'll see the new key printed, with its ID and expiry on standard error.

2. On every process that polls the server, set that key as `ANTHROPIC_ENVIRONMENT_KEY` and restart the process.

3. Run `cma-server-admin revoke-key` against the old key, but only once no worker is using it. A worker we missed would get a `401` error and give up whichever session it was serving.

Send me the list of restarted processes before step 3.

Ana